**Managed Agents with a self-hosted sandbox: which OpenTelemetry setup shows the whole picture?**

Both kinds of tracing together. Coverage for Claude Managed Agents splits three ways between SDK tracing (from the Anthropic SDK) and API tracing (from the Claude API):

- Sessions API requests are traced by either one.
- Managed Agents turns are traced only by API tracing.
- Tools in a self-hosted sandbox are traced only by SDK tracing.

With SDK tracing alone, you see session requests and sandbox tools but no turns. With API tracing alone, you see session requests and turns but not the self-hosted sandbox tools. Since your agent has both turns and self-hosted tools, enable SDK tracing and API tracing to see them together.